A Claude Managed Agent handles its persistent memory as ordinary files. It has no special tool for the purpose and relies on `read`, `write`, `edit`, `glob`, `grep` and `bash`, the same file tools it uses elsewhere. This works because every memory store attached to the session (a public beta feature holding text documents across sessions) shows up as a directory in the container, FUSE-mounted in the case of cloud sandboxes. Each store's location is `/mnt/memory/<store-name>/`.